Looking for a single string to show on screen, the developer of a Go train-station kiosk searches Claude's reply and finds a list instead. That list is how the Claude API Go SDK delivers output: the response from `client.Messages.New` keeps it as blocks in `response.Content`.

Each block reveals its concrete type through `block.AsAny()`, which suits a Go type switch. The case for `anthropic.TextBlock` catches the blocks that contain text, and the `Text` field holds the words themselves.

```go
for _, block := range response.Content {
    switch variant := block.AsAny().(type) {
    case anthropic.TextBlock:
        fmt.Println(variant.Text)
    }
}
```

Inside the case, `variant` has the type `anthropic.TextBlock`, so `variant.Text` can be read directly. A block of any other type matches no case in this switch and is skipped. For the kiosk, the developer swaps `fmt.Println` for the function that draws text on the display.